**Comparison: CLUE Triage and CLUE Investigate**

Over several months, Jackie Bow's Detection Platform Engineering team at Anthropic built CLUE, short for Claude Looks Up Evidence. It is a detection and response platform in which Claude powers a natural language interface and reaches Anthropic's internal systems directly via tool use, instead of giving analysts one more dashboard. Two of its parts serve different moments in an analyst's work.

| | CLUE Triage | CLUE Investigate |
|---|---|---|
| What starts it | Alerts flowing in | An analyst's question in natural language |
| Job | First-pass triage before a human analyst sees the alert | Querying all security-critical logs |
| What Claude does | Uses tools to enrich each alert with context from Slack messages, internal documentation, code repositories and data warehouses | Executes the necessary SQL queries and gathers findings |
| Output | A disposition and a confidence score | A coherent investigation summary |

CLUE Triage chooses among four dispositions: false positive, true positive, malicious, or expected behavior. The confidence score tells analysts where to focus their attention.

CLUE Investigate answers questions such as "What are all the failed logins for this system over the past day?" It runs an agentic loop, in which an orchestrator issues commands to sub-agents that execute queries in parallel, collect what they find and synthesize the results. Bow's view is that "Claude is much better at writing precise queries than humans are."

Anthropic reported figures for the investigation side. Work that would take hours of manual correlation runs in three to four minutes. Across investigations, CLUE averages 25 tool calls and nearly 11 queries per session, which Anthropic describes as far more than an analyst could reasonably execute manually, and with higher precision.